**Before I build anything, can you show me real SQL that Claude produced from a plain-English question spanning two tables?**

The Claude Cookbook guide "Text to SQL with Claude" (September 23, 2024) shows one. Its Python code, which sets the model to `claude-sonnet-5-5`, sent a few-shot prompt: the schema of a SQLite database with `employees` and `departments` tables, three sample questions with their SQL, and the question "What are the names and salaries of employees in the Marketing department?" The generated query was:

```sql
SELECT e.name, e.salary
FROM employees e
JOIN departments d ON e.department_id = d.id
WHERE d.name = 'Marketing';
```

The query joins the two tables by matching `e.department_id` with `d.id`, filters on the department name, and returns the two requested columns. Run against the guide's test database, it returned 20 rows of names and salaries.